When a prompt to take a break appeared in Claude, Ingrid, a novelist on the Pro plan, assumed she had used up her allowance and started pricing an upgrade. The prompt had nothing to do with her subscription's allowance. It was a break reminder, a nudge she had set to appear after a chosen amount of daily time with Claude. Break reminders and quiet hours, which add light friction during reserved windows, are boundaries that people choose for themselves, and they are separate from a Claude plan's usage limits. Ingrid can dismiss the reminder and keep writing, or change it under Settings > Wellbeing (Settings > Time and focus in the older layout). Both controls are in beta on Free, Pro, Max, and Ultra plans.